Dolores Amaya has just been made owner of her transit agency's organization in Claude for Government. Her first week's list includes shortening how long sessions last and checking which Claude products her planners get, and she doesn't know where those controls are.

All of them are on the Config page, where tenant administrators and organization owners set product behavior for the people they manage. It covers things such as session limits, which products members get, and telemetry. Dolores opens the admin portal and goes to **Settings > Config**.

When she compares notes with the tenant administrator, who works one level above her, their screens look familiar to each other. The Config page appears at both the tenant and the organization level, with the same list of settings at each.